Every morning Nadia, a QA engineer, opens Claude Code and approves the same test command she approved yesterday. She has started to wonder whether her answers are being saved at all.

This is the default behavior. Permission approvals in Claude Code last only for the current session, so a new session asks again. Nadia has three ways to make an approval persist:

- Pick "always allow" when the permission prompt appears.
- Add the command's pattern to `permissions.allow` in `.claude/settings.json`.
- Run `/permissions` inside Claude Code and manage the rules interactively.

For one test command, choosing "always allow" the next time the prompt comes up settles it. If she would like to handle several rules in one sitting, `/permissions` lets her do that from within the session.